List Deployment Runs (`GET /v1/deployment_runs`), a beta Managed Agents endpoint of the Claude API, answers a successful request with status 200 and a JSON object that has two top-level fields. `data` is an array of deployment run objects, each recording one scheduled or manual run of a deployment. `next_page` is an opaque pagination cursor, and it is null when there are no more results. To fetch the following page, pass that cursor in the `page` query parameter. An invalid or expired cursor returns 400.